In a genealogy app, a Go developer is defining a struct for failed agent requests and has so far guessed at the fields from a single log line. The shape is fixed and needs no guessing. A failed call to a Claude Managed Agents endpoint (beta header `managed-agents-2026-04-01`) returns an HTTP status code together with a JSON body that has three top-level fields:

```json
{
  "type": "error",
  "error": {
    "type": "invalid_request_error",
    "message": "Description of what went wrong"
  },
  "request_id": "req_011CRv1W3XQ8XpFikNYG7RnE"
}
```

The outer `type` reads `"error"`. The nested `error` object has a `type` of its own, which names the kind of failure, and a `message` written for people. The third field is `request_id`. Nothing here is special to Managed Agents: this is the standard Anthropic API error format, so the struct can be named and shared as a general one.